**Outer loop in the K-12 AI fluency course: what is it?**

It is the Delegation-Diligence loop. In Claude Academy's AI Fluency for K-12 Educators course, this loop frames every interaction an educator has with AI. Before you start, you decide what is right to hand off, which covers the task, the tool and the data. That half is Delegation. Once the AI has responded, you take responsibility for what came back, and that half is Diligence. A teacher analyzing student performance would therefore begin by choosing which parts of the work AI should touch, and finish by validating the output against what she knows and standing behind the final product.